# Worked Example: Reading RTMS Bot Settings from the Environment

The RTMS bot guide in the partner-built Zoom plugin, found in Anthropic's anthropics/knowledge-work-plugins repository, configures bots that read Zoom Real-Time Media Streams (RTMS) over WebSockets. For production it recommends loading retry settings from environment variables, using this function:

```javascript
function loadConfig() {
    return {
        connection_timeout_ms: 
            parseInt(process.env.RTMS_CONNECTION_TIMEOUT_MS) || 10000,
        connection_max_attempts: 
            parseInt(process.env.RTMS_CONNECTION_MAX_ATTEMPTS) || 5,
        connection_retry_delay_ms: 
            parseInt(process.env.RTMS_CONNECTION_RETRY_DELAY_MS) || 5000,
        reconnect_max_attempts: 
            parseInt(process.env.RTMS_RECONNECT_MAX_ATTEMPTS) || 3,
        reconnect_base_delay_ms: 
            parseInt(process.env.RTMS_RECONNECT_BASE_DELAY_MS) || 2000,
        keepalive_interval_ms: 
            Math.max(parseInt(process.env.RTMS_KEEPALIVE_INTERVAL_MS) || 5000, 3000),
        keepalive_timeout_ms: 
            parseInt(process.env.RTMS_KEEPALIVE_TIMEOUT_MS) || 15000,
        webhook_wait_timeout_ms: 
            parseInt(process.env.RTMS_WEBHOOK_WAIT_TIMEOUT_MS) || 300000
    };
}
```

Every line parses a variable as an integer and falls back to a default. Suppose a deployment sets only two variables:

```bash
export RTMS_CONNECTION_MAX_ATTEMPTS=10
export RTMS_KEEPALIVE_INTERVAL_MS=1000
```

The first override takes effect directly: the bot may now try the initial WebSocket connection 10 times instead of the default maximum of 5. The other initial-connection values keep their defaults, a 10-second handshake timeout and a constant 5-second delay between attempts.

The second override is corrected. Keep-alive pings default to one every 5 seconds with a 3-second minimum, and `Math.max(..., 3000)` raises the requested 1000 to 3000, so the bot pings every 3 seconds. Because nothing else was set, it still expects a pong within 15 seconds and still waits up to 5 minutes (300000 ms) for the `meeting.rtms_started` webhook.